**Q: Does the Zoom Scheduler API have anything for teams and users? I'd like to know what's on offer before I plan around it.**

It has one operation for each, as listed in the Scheduler reference of the partner-built Zoom plugin for Claude (`references/scheduler.md` in its rest-api skill):

```
GET /scheduler/teams
GET /scheduler/users/{userId}
```

The team tag's single operation is the first one, summarized as "List team", with operation ID `Listteam`. The tag name is singular, while the path uses the plural `teams`. The users tag's single operation is the second one, summarized as "Get user", with operation ID `get_user`, and it takes a `userId` in the path. Both operations use GET, and the inventory shows no POST, PATCH or DELETE under either tag.